**Does a predefined agent keep its own setup in a workflow run?**

*I have a reviewer agent with its own prompt and model. If I list it in `workflows.predefined_agents`, won't the parent agent's settings override it?*

No. In Claude Managed Agents (beta), a dynamic workflow run is a batch of work that the session's agent plans and spreads across threads. An agent listed in `workflows.predefined_agents` runs there with its own configuration. It behaves the way a roster agent does when a coordinator delegates to it, where the model, system prompt, tools, MCP servers and skills come from that agent's own config. Borrowing from the session agent applies to the other kind of worker, the agents that the workflow defines itself. Your listed reviewer stays as you configured it.